For her physics reading group, Aiko has been sent a link to a preprint, and it opens the paper's abstract page on arXiv. She wants the full paper on screen to go through with Claude and wonders whether she must first hunt for the PDF address.

That step is unnecessary with the PDF Viewer plugin from Anthropic's anthropics/knowledge-work-plugins repository. Its `/pdf-viewer:open` command, which displays a PDF in a live interactive viewer, automatically converts an arXiv abstract link of the form `arxiv.org/abs/...` to the PDF URL. Aiko can paste the link she received straight after the command.

The conversion is listed for arXiv links only. For any other PDF on the web, the command asks for a direct HTTPS URL, meaning the PDF link and not a landing page.